**Token endpoint rejects a URL**

The **Token endpoint** field in claude.ai, part of an MCP tunnel's Tunnel OAuth configuration in Claude Enterprise, accepts only two kinds of URL. One is a URL under `tunnel.anthropic.com`. The other is a URL on the origin of the **Authorization endpoint** field's value. If the field rejects what you entered, replace it with a URL of either kind.